**Comparison: Knowledge Base, Datapack and Other Tools in Meko**

Meko, a Claude marketplace plugin that stores shared context for AI agents and humans, has large families of memory and conversation tools. Nine further tools sit outside those two families, and Meko's listing treats them with different amounts of detail.

| Group | Number of tools | Tool names |
|---|---|---|
| Datapack | 5 | `datapack_create`, `datapack_describe`, `datapack_list`, `datapack_update`, `datapack_delete` |
| Artifact | 2 | `artifact_get`, `artifact_put` |
| Knowledge base | 1 | `knowledgebase_search` |
| Token usage | 1 | `track_token_usage` |

The knowledge base has only one tool named for it, yet it is the group that Meko describes as a feature. Users upload documents into a hosted knowledge base, and Meko says that doing so spares them from writing complex data pre-processing pipelines. The matching tool name is `knowledgebase_search`, with "knowledgebase" written as one word.

Datapacks show the opposite pattern. They have the most tools of the four groups, with names ending in create, describe, list, update and delete, but Meko's marketplace listing mentions datapacks only through those tool names.

Artifacts also appear only by tool name, as the pair `artifact_get` and `artifact_put`. The word "put" occurs in no other Meko tool name.

The last tool, `track_token_usage`, stands alone. It is the only Meko tool whose name begins with a verb, while the others begin with the kind of item involved, such as artifact, datapack or knowledgebase.